**Q: My manager thinks Zoom QSS is only for troubleshooting bad calls. I think it has planning and reporting uses too. Am I right?**

You are. The QSS monitoring guide in the partner-built Zoom plugin for Claude lists five use cases for Zoom QSS (Quality of Service Subscription), and troubleshooting, meaning diagnosing call quality issues in real time, is only one of them. Network monitoring tracks network quality across an organization. Capacity planning draws on bandwidth usage patterns. SLA compliance means monitoring meeting quality for SLA reporting. Proactive alerts notify IT when quality degrades. Capacity planning and SLA compliance are the two that match the planning and reporting uses you had in mind.